# Code review: a CI step for a Claude Code plugin's eval suite

The pull request adds this step to test a plugin's behavior:

```bash
claude plugin eval --json . --threshold 0.8
```

**Target position.** `--json` takes an optional path, so it reads the `.` after it as its own value. Move the target first. With no path, `--json` prints the result document to stdout; give it a path ending in `.json` to get a file for archiving. Either way the run goes quiet, with no progress lines or summary table, so investigate low scores locally without the flag.

**Trust.** A checkout that Claude Code doesn't already trust triggers the first-run trust prompt, and a run that cannot ask is refused with exit 1. Add `--trust-plugin`. It suits only plugins whose code and suite you'd run yourself, which holds for our own repository.

**Models.** Nothing is pinned. The agent under test falls back to each case's `model`, then `ANTHROPIC_MODEL`, then Claude Code's default, so a model rollout could look like a regression. The judge for `llm` and `baseline` graders defaults to the background-task model. Set `--model` and `--judge-model` to keep scores comparable.

**Report.** Add `--no-publish` to keep the HTML report local. Its opposite, `--publish-report`, publishes even where the report would stay local by default, as in a run started by a Claude Code session. `aggregate-result.json` and `report.html` land in `<eval dir>/results/<timestamp>/` unless `--output-dir <dir>` redirects them.

Suggested replacement, which also adds a cost ceiling:

```bash
claude plugin eval . \
  --trust-plugin \
  --json results.json \
  --threshold 0.8 \
  --model claude-sonnet-5 \
  --judge-model claude-haiku-4-5 \
  --no-publish \
  --max-cost-usd 20
```

Archive `results.json` and fail the build on the exit code.